# Lab: Ranking Prompt-Audit Findings by Severity for Claude Opus 5

**Setup.** Open a `claude` session in your project and enter one command:

```text
/claude-api prompt-audit
```

It comes from the Claude API skill bundled with Claude Code. It reads prompts and request code alike and reports whatever was written for a different model.

**Task.** Anthropic's sample run on a support-desk agent targeting Claude Opus 5 produced 10 findings. Put these in order of urgency:

- A. `support_agent.py` sends `budget_tokens`.
- B. One rule says confirm before every refund; another says process every eligible refund immediately.
- C. The reply must be a complete recap and also at most three sentences.
- D. The prompt has a `<scratchpad>` and "reason step by step."
- E. A mandatory 6-step procedure sits alongside "investigate fully even when the ticket looks simple."

**Answer.** A comes first. Claude Opus 5 returns a 400 error for `budget_tokens`, so the code cannot run on its target model. The audit called this an outage and everything else a quality problem. It listed the contradictions (B, C) next, then the scaffolding that fights the model (D, E). For D it noted that step-by-step reasoning is now a request parameter, not prose. E forced four tool calls on a "where's my package" ticket.

**What each fix buys.** Anthropic measured legacy patterns one at a time on Claude Opus 5. Taking out contradictory rules, a retired thinking setting, or a hand-rolled scratchpad that conflicts with the model's own thinking restored accuracy in each case. Taking out "verify twice" reduced cost per ticket, and taking out "be maximally thorough" reduced it nearly as much.